Two months after a speed project on a code-review bot, a new engineer finds the note "30% faster" and can't interpret it. He doesn't know whether it refers to the typical pull request or the slowest ones, what quality level was held, or when the comparison ran.

A Claude API latency report avoids this with a section on what was assumed. It records:

- the scope of the work
- the wait being optimized and the percentile, such as the typical task or the slow tail
- the quality bar
- the cost limit
- the platform
- where and when the baseline was measured
- which reference pages were opened, and when

The place and time of the baseline matter because latency varies with traffic load and time of day. When he reruns the project, he writes these items down beside the results, so later readers know the conditions behind each number.